Aiming the cheapest test at a rule, after using that rule to predict a new case while nothing has yet been built, is the approach laid out by one skill in the Claude plugin marketplace. The rule in question is the single one that lies behind a family of related results, and the same skill has Claude give a plain-verdict review on request. It is named what-if-the-theorist-built-this, and it is the one skill that ships in the plugin "What If the Theorist Built This", made by Lex from SigmaStudioz.